**After updating our Claude IP allowlist, the ranges came back in a different order than I sent. Did something go wrong halfway?**

Nothing failed. The response to `POST /v1/organizations/ip_allowlist` (Admin API, beta) returns the new list sorted as text. Send `["198.51.100.0/24", "203.0.113.0/24", "2001:db8::/48"]` and you get:

```json
"ip_ranges": ["198.51.100.0/24", "2001:db8::/48", "203.0.113.0/24"]
```

The IPv6 range lands in the middle because of character order. If your script verifies the result, compare the ranges without regard to order. As for halfway states, a request saves all of its changes or none of them, so a partial update doesn't occur. The response also carries a new `ip_ranges_version`, the string that identifies the list you just saved.